**Does a mid-chat system message replace my original system prompt?**

*After I add a `SystemMessageParam` to the history in C#, should I drop or merge the `System` string on the next Claude API request?*

Do neither. `System` on `MessageCreateParams` stays exactly as it was, and the new instruction lives in `Messages`, right after a user message. In the Anthropic C# SDK, a first request that sent `System = "You are a code reviewer."` is followed by a second that sends the same string:

```csharp
messages.Add(new UserMessageParam { Content = "Now review the calling code." });
messages.Add(new SystemMessageParam { Content = "From now on, include type annotations." });

var second = await client.Messages.Create(new MessageCreateParams
{
    Model = "claude-opus-5-6", MaxTokens = 1024, System = "You are a code reviewer.", Messages = messages,
});
```

Here `messages` is the `List<MessageParam>` that already holds the first user turn and the assistant's reply.